A founder who put together a first demo without an engineer is deciding whether the senior technical hire has to come before or after there is something to show. Vulcan Technologies, the YC S25 regulatory startup, took the second route. Co-founders Tanner Jones and Aleksander Mekhanik first built their prototype for Virginia's governor's office using Claude. After that, they hired Christopher Minge as CTO. Minge had worked at Google on Gemini and Waymo. According to Anthropic's November 2025 article "How three YC startups built their companies with Claude Code," the three-person team's velocity multiplied again once Claude Code, Anthropic's agentic coding tool, launched. The order at Vulcan was therefore the prototype, then the CTO hire, then the speed-up from Claude Code.